**New to this. The sample status line JSON for Claude Code has `effort`, `vim` and `agent`, but the data my script gets doesn't. Did I set something up wrong?**

Probably not, since those three objects are conditional. Claude Code sends each one only when it applies to your session:

- `effort` is included when the current model supports the reasoning effort parameter.
- `vim` is included when vim mode is enabled.
- `agent` is included when you run with the `--agent` flag or have agent settings configured.

When a condition isn't met, the key is left out of the JSON on stdin. Have your script read `effort.level`, `vim.mode` and `agent.name` with a fallback:

```bash
jq -r '.agent.name // empty'
```